BM25 stands for Best Match 25. It is a popular algorithm for lexical search, meaning search for exact keyword matches, in RAG (retrieval-augmented generation) pipelines. The Claude Academy course "Claude with Amazon Bedrock" pairs BM25 with semantic search, which uses embeddings and focuses on meaning. BM25 covers the cases where precise keyword matching is needed, such as a query for a specific incident ID.